**My PDF form has fields with useless names like Text1 and Field_7. Can the pdf-viewer plugin cope with that?**

It can. Unlike headless form tools, the view-pdf skill in Anthropic's anthropics/knowledge-work-plugins repository gives live visual feedback and handles cryptic or unnamed fields whose labels are printed on the page rather than stored in field metadata. Claude is told to inspect the `formFields` (name, type, page, bounding box) that `display_pdf` returns. When names are cryptic, like `Text1` or `Field_7`, it captures the pages with `get_screenshot` and matches bounding boxes to the visual labels. It asks you for values using those visual labels, or infers them from context, then runs `fill_form` followed by `get_screenshot`. You confirm the result or edit it directly in the viewer.